Reviewing a pull request for a fantasy-football assistant, a maintainer spots the string `managed-agents-2026-04-01` attached to outgoing requests and proposes removing it as leftover clutter.

The string should stay. It is a beta header. On Claude Platform, beta headers give access to experimental features and new model capabilities before they become part of the standard API. This one is the header that Claude Managed Agents requires, including its permission policies, which control which tool calls an agent can run.

The assistant creates agents and sessions through Managed Agents, which is in beta, so the header is a requirement for what the code does. A short comment beside the string, naming the beta feature it gives access to, would keep the next reviewer from making the same suggestion.